Claude Academy, the site for courses, tutorials and completion badges about Claude and AI, is now the destination of the address anthropic.com/learn. That address redirects to Claude Academy, whose own address is academy.claude.com. The redirect was stated in the same Claude changelog entry that announced Claude Academy as generally available.